**Q: When Claude needs to fill a table or write a Python callback in TouchDesigner, which plugin skill applies?**

Both jobs belong to td-dat-family, one of the skills in the TouchDesigner plugin for Claude. It covers operations on DATs, a TouchDesigner operator family, and its description lists table data, Python callbacks, parameter execute and CHOP execute. The skill is meant to be used when creating or populating any DAT. CHOP execute appears under td-dat-family even though the plugin has a separate skill, td-chop-family, for creating CHOPs and driving parameters from them.